Staging and production copies of an aquarium's exhibit-caption writer share an identity provider, and their tokens differ in a claim called `env`. The developer wants only production to get Claude API credentials, adds that condition, and finds production refused as well.

The condition lives in the `claims` map of a Workload Identity Federation (WIF) federation rule. Each key in that map is checked against the top-level JWT claim with the same name. To debug, the developer decodes the token:

```bash
jq -rR 'split(".")[1] | gsub("-";"+") | gsub("_";"/") | @base64d | fromjson' <<< "$JWT"
```

Then, for every key in `claims`, she looks for a same-named claim at the top level of the payload and compares values. In her token, `env` turns out to be nested inside another object, so no top-level `env` claim exists for the rule's key to be compared with.